**Q: I'm new to Windows programming. What is the loop with PeekMessage that I keep seeing in Zoom's Video SDK examples, and which samples have it?**

It is the Windows message loop, and according to the Zoom plugin's samples reference, every Zoom Video SDK Windows sample includes one:

```cpp
while (!g_exit) {
    MSG msg;
    while (PeekMessage(&msg, NULL, 0, 0, PM_REMOVE)) {
        TranslateMessage(&msg);
        DispatchMessage(&msg);
    }
    Sleep(10);
}
```

The outer loop keeps running until `g_exit` becomes true. On each pass, the inner loop takes messages with `PeekMessage` and hands each one to `TranslateMessage` and then `DispatchMessage`. Once the inner loop ends, the code calls `Sleep(10)` and goes around again. In its `VSDK_SkeletonDemo` walkthrough, the reference marks the message loop as "CRITICAL".